**About 90% of our Claude input comes from the prompt cache. Does heavy caching let us dodge the US-only inference premium?**

Caching lowers the amount the premium is applied to, but cached tokens still pay it. On Claude 4.6 and later models, choosing US-only inference with `inference_geo: "us"` multiplies every token category by 1.1: input, output, cache writes and cache reads. A cache read on Claude Opus 5.6, normally $0.20 per million tokens, becomes $0.22; other models start from their own cache read price. Claude Haiku 5.5 charges higher prices for prompts over 100,000 tokens, and the 1.1x multiplier applies to those higher prices too. Global routing, the default, stays at standard pricing.